Claude Cowork can follow a market sizing with detailed competitor profiles, which pull together recent moves, positioning and market share estimates for the market's key players. The user asks for them in a follow-up prompt and lists what each profile should contain, as in this example:

```
Create detailed competitor profiles for the top 5 players. Include recent product launches, funding, reported revenue if available, and positioning.
```